Some tasks call for deep reasoning yet end in only a brief answer. On the Claude API, handle them by using structured outputs for the response and choosing the effort level as its own setting. In other cases, simply requesting a shorter answer helps, and it often shortens the thinking as well, based on the Claude Cookbook's latency tests on 5.5 models. Both tactics go after the part of a request that usually takes the most time: output.